Senior counsel or leadership should hear about a regulatory development once it meets one of five criteria. A regulator may have opened an inquiry or investigation involving the organization, or a data transfer mechanism it depends on may have been challenged or invalidated. A compliance deadline requiring organizational changes may be near. Enforcement in the same sector may signal heightened scrutiny, or new regulation or guidance may directly affect core business activities. These escalation criteria appear in the compliance-check skill of Anthropic's Legal Productivity Plugin.